Two separate choices shape a Claude Code session. Picking a model fixes the level of capability and knowledge available. A second choice decides how much work that model puts in, and it affects token usage and cost on every model. Overshooting the task's complexity is expensive, and so is undershooting it. That second choice is the effort level, a signal of how hard to work that adds nothing to the model's knowledge.